**We'd like one runner image for test and production. The reply-capture hook does nothing without its variable, so can't we just bake it into both?**

Keep it out of production. For Claude Code self-hosted environments (public beta, Team and Enterprise plans), the end-to-end capture hook belongs only on runners that serve your test environment. It is a Stop hook that runs when Claude finishes a turn.

You're right that it is a no-op while `E2E_REPLY_DIR` is unset or names a missing directory. Once that directory exists and the variable is set, though, the hook writes every session's final reply to disk. On a throwaway CI runner that is harmless. In a production runner image the variable might be set by accident, so don't carry the hook there.